Claude for Excel shares context with Claude for PowerPoint, Claude for Word, and Claude for Outlook. As a result, a single conversation can span the user's open workbook, presentation, document, and inbox across these Microsoft 365 (M365) apps. Claude for Excel itself is an add-in that is generally available to Pro, Max, Team, and Enterprise plans.